The MCP connector is unavailable on the `bedrock-mantle` endpoint, where Claude in Amazon Bedrock serves the Messages API. Agent Skills and programmatic tool calling are unavailable there too. These three make up the agent infrastructure category of unsupported features. The restriction describes `bedrock-mantle` only, and Claude Managed Agents on Amazon Bedrock has its own endpoint with its own differences.